Marta runs a small ceramics studio and has a website she likes, but no designer and no copywriter. She wants to send an email that looks and sounds like her site without hiring two people.

A plugin listed in the Claude marketplace on claude.com, Email Design & Copy - Automations.app, covers this. It combines email design, email copy and an email writer in one pack. The starting point is a website URL, so Marta would supply her studio's address. A brand kit can be added, but it is optional. From those inputs the plugin creates subject lines, preheaders (the short preview text that accompanies a subject line), calls to action and responsive email HTML. The listing has an "Add to Claude" link for adding it.